**Resumable Messages supported models, by family**

Resumable Messages, which continue a paused turn with a resumption token, are in beta on the Messages API for these models:

- **Claude Fable:** 5.2, 5.1, 5
- **Claude Mythos:** 5.2, 5.1, 5
- **Claude Opus:** 5.6, 5.5, 5, 4.8
- **Claude Sonnet:** 5.6, 5.5, 5
- **Claude Haiku:** 5.5

The list holds for the Claude API, Claude Models on Google Cloud (Anthropic managed), Claude Models on Google Cloud (Google managed) and Microsoft Foundry (hosted on Anthropic). Other platforms have lists of their own.